How does a developer control the geography in which a Claude model runs inference when calling Claude Platform on AWS? The control works at the level of the individual request: each API call carries a parameter that pins its inference to a specific geography. On this Anthropic-operated, AWS Marketplace-billed platform, the parameter to set is `inference_geo`.